A developer runs a contract-review tool on the Claude API and is preparing a second deployment for a customer on Microsoft Foundry. When a model refuses a request, her code retries on another model, and she wants that retry to get credit for cached input the first model already read. She wonders whether this works outside the Claude API.

Fallback credit on Claude Platform fits this goal. A refusal can carry a token that the retry redeems. The feature is in beta, and it is enabled by sending `fallback-credit-2026-07-01` in the `anthropic-beta` header.

Her second deployment is covered. Fallback credit is in beta on the Claude API, Amazon Bedrock (including bedrock-runtime), Claude Platform on AWS, Claude Models on Google Cloud (both Anthropic managed and Google managed), and Microsoft Foundry.